**Q: Besides things like join explosion and survivorship bias, what other statistical mistakes does `/validate-data` look for?**

The `/validate-data` skill, part of the Data Analyst plugin in Anthropic's knowledge-work-plugins GitHub repository, reviews an analysis before it is shared. After its detailed pitfalls, it lists seven "other statistical traps" to check for:

1. Simpson's paradox
2. Correlation presented as causation without supporting evidence
3. Small sample sizes leading to unreliable conclusions
4. Outliers disproportionately affecting averages
5. Multiple testing, or cherry-picking significant results
6. Look-ahead bias
7. Cherry-picked time ranges that favor a particular narrative

Cherry-picking appears twice on the list: once for selecting significant results and once for selecting time ranges.